Both questions to the client came back clean: the furniture importer using a customs-paperwork drafter is approved by Anthropic and linked its record to the right organization. The status still hasn't turned, so the vendor needs to audit itself.

For end-customer zero data retention (ZDR) on the Claude API, a platform whose `data_retention_exemption` status check isn't returning `active` confirms these prerequisites:

- The organization serving end customers has a Legacy ZDR arrangement.
- Anthropic has approved the platform's company for Enterprise Frontier Safeguards.
- The organization creating user profiles and links is on the Claude API, is set to **Customer use**, and has no HIPAA readiness.
- An admin who can accept the terms is available.

Two more items complete the audit. The Platform Zero Data Retention terms must have been accepted in the Verification Portal, and the importer's user profile must have `access_type` set to `application`.